# Code review: counting connector approvals in Cowork events

A platform team on a Team plan exports Cowork events through OpenTelemetry (available on Team and Enterprise plans) and wants to know how often each connector tool is approved. This Python draft takes the attributes of `tool_decision` events as dictionaries:

```python
from collections import Counter

def approvals(decisions):
    return Counter(d["tool_name"] for d in decisions if d["decision"] == "accept")
```

**Comment 1: connectors collapse into one bucket.** Cowork records a tool from an MCP server, such as a connector, under the literal `tool_name` value `mcp_tool`. The real names are in `tool_parameters`, a JSON string of tool-specific parameters that includes `mcp_server_name` and `mcp_tool_name` for MCP tools.

**Comment 2: `tool_name` doesn't reveal the origin.** An MCP tool that replaces a built-in tool such as `Bash` takes that tool's name. Read `tool_source` instead: it is `"builtin"` for a built-in tool, and `"mcp"` or `"sdk_host_builtin_mcp"` for a tool from an MCP server.

**Comment 3: the names can be missing.** Content capture is the organization setting that chooses what content events carry. If it doesn't include `toolDetails`, `tool_parameters` can be absent, and both MCP names go with it. The code needs a fallback.

```python
import json
from collections import Counter

def label(d):
    if d["tool_source"] == "builtin":
        return d["tool_name"]
    params = json.loads(d.get("tool_parameters") or "{}")
    server = params.get("mcp_server_name", "unknown")
    tool = params.get("mcp_tool_name", d["tool_name"])
    return f"{server}/{tool}"

def approvals(decisions):
    return Counter(label(d) for d in decisions if d["decision"] == "accept")
```

**Comment 4: adding run times later.** Join on `tool_use_id`, the unique identifier of a tool call. A `tool_result` event for the same call carries the same value, along with `success` and `duration_ms`.